Salesforce is the shared background of the two people behind You.com, an Anthropic customer that builds on Claude. One served as Salesforce's Chief Scientist and, by the account in Anthropic's customer story, ranks as the fourth most-cited researcher in Natural Language Processing (NLP): that is Richard Socher. The other had led AI research at Salesforce and held the CTO role at You.com when the story appeared: that is Bryan McCann.